**A helper that can't see its newer colleague**

Imran has Claude Code run a frontend worker and, ten minutes later, a named API worker. He wants them to trade notes, but the frontend worker seems unaware that the other exists.

Subagents learn about each other from the sibling roster, a system reminder in a non-fork subagent's initial context. It lists `main` and every other named agent in the session, each a valid `to` value for the `SendMessage` tool. The roster appears only when the subagent's tools include `SendMessage` and at least one other agent has a name, either given by Claude when spawning it or held as an agent team teammate. It is a snapshot taken when the subagent starts, so agents named later don't appear. Imran's API worker was named after the frontend worker started, which is why that roster lacks it.